**A push check that fires on the wrong commands**

Team lead Hannah wrote a script meant to stop Claude Code from pushing to the remote repository. She filtered it with `"if": "Bash(git push *)"`, then saw it run on a harmless `echo $(date)`.

This is expected behavior for the `if` filter on Claude Code hooks, which are handlers that run automatically on events such as `PreToolUse`. Bash matching there is best-effort. A pattern that specifies more than the command name, as `Bash(git push *)` does, runs the hook anyway when the command contains `$()`, backticks, or `$VAR`. When Claude Code can't split the Bash input into subcommands, it also runs the hook without applying the pattern.

Hannah's script therefore can't assume every call it receives is a push. For her real goal, enforcing an allow or deny, she should use Claude Code's permission system rather than a hook.